**Q: Am I right that I can try Antwork in Claude without paying or pasting in an API key?**

Yes, going by Antwork's listing in the Claude marketplace. The social-media plugin is described there as having a free plan, and the listing says it uses OAuth sign-in and needs no API key, so you authorize it by signing in. The plugin includes a connector named Antwork, an MCP (Model Context Protocol) connector that connects to api.antwork.io. The listing's own short wording is "Free plan, OAuth sign-in, no API key."